A researcher in a university lab started a background job by mistake and wants it stopped. His list of jobs is also crowded with old ones that ended weeks ago.

These jobs are dreams in the Claude API beta, which are asynchronous jobs that use past sessions to produce a reorganized version of a memory store. The right call depends on a dream's status:

```
POST /v1/dreams/{dream_id}/cancel
POST /v1/dreams/{dream_id}/archive
```

Cancel a Dream stops a dream that is `pending` or `running`, so it fits the job he launched by mistake. Archive a Dream hides a `completed`, `failed` or `canceled` dream from the default list of dreams, so it fits the old entries. Canceling applies to unfinished dreams and archiving to ended ones. He can confirm a dream's status beforehand with `GET /v1/dreams/{dream_id}`.